**Q: Budget nearly spent, test score still rising. Hard stop? (Claude app, eval hill-climbing, cost is a guardrail.)**

Don't stop cold, and don't run past the limit silently. When the held-out test score is clearly still climbing, continuing beyond the agreed ceiling is worth offering to whoever set it, but exceeding it needs their approval first. Make sure the spend figure is complete, too. Recompute cumulative spend every round from the `results.jsonl` files, add the billed usage on any failed attempts recorded in `errors.jsonl`, and check the total against the ceiling. If the next round of changing the app and rerunning the eval would take you over, ask before launching it.